**Q: Strange one. Our repository is set to Manual, nobody commented or added a label, and PR Steward still started on a colleague's pull request. I thought Manual meant it never runs unprompted?**

Manual has an exception that could explain this. In a repository set to **Manual (@claude steward)**, PR Steward normally starts when a person with write access comments `@claude steward` or adds the `claude-pr-steward-watching` label. But if a developer selects **Act on its own**, PR Steward also starts on that developer's pull requests in a Manual repository. Ask your colleague whether they selected it. If PR Steward shouldn't start in the repository at all, set its **Steward** menu to **Off** on the **Claude Ship** page.